A study coordinator is asked by her principal investigator to check that the draft protocol shows how participants are kept safe and what rights they hold. The clinical-trial-protocol skill, part of Anthropic's anthropics/healthcare repository, gives Claude two lists for the Risk Minimization Strategies part of Section 2.3, and she can compare the draft against both.

The first answers how risks are minimized:

- patient selection via eligibility criteria
- dose selection from prior data
- frequent monitoring per the SoA (the protocol's schedule of activities)
- stopping rules
- trained staff
- oversight by a DSMB (data and safety monitoring board)

The second covers participant protections: informed consent, voluntary participation, withdrawal rights and confidentiality. The skill places both lists in subsection C, Assessment of Potential Risks and Benefits, after the risk-benefit balance, with a target of about 20 lines.